**Broker or browser for Microsoft 365 sign-in (Claude Desktop on 3P)**

Microsoft 365 sign-in in a third-party (3P) Claude Desktop deployment can go through the operating system's identity broker or through the browser. On macOS the broker is the Company Portal SSO extension, on Windows it is Web Account Manager, and Linux has none. An administrator can insist on the broker with `required` (sign-in fails without it, and Linux does not support the value), force the browser with `disabled`, or keep the default `auto`, which falls back from broker to browser. The key is `microsoftAuthBroker`, introduced in version 1.19367.0.

```json
{"microsoftAuthBroker": "disabled"}
```